**Is Boto3 mandatory for Claude on Amazon Bedrock?** *My lead insists that since Bedrock is an AWS service, only AWS libraries can talk to it.*

Your lead has half of it. An AWS SDK does work directly, and for Python that is Boto3:

```bash
pip install "boto3>=1.28.59"
```

It isn't the only route, though, because Anthropic's client SDKs support Bedrock as well. Your team can pick either library family. With either one, expect a call through Bedrock to differ slightly from a call made straight to the Claude API.

One caution applies to the Anthropic route: the latest SDK defaults to API version `2026-10-21`, which Claude models numbered 4.6 or lower don't support on Bedrock, so those models need the earlier major SDK version, pinned.